An IT administrator rolling out Claude to a marketing team was asked by a colleague, "When Anthropic studies usage trends, are its employees reading our chats?" For Clio, Anthropic's system for aggregated, privacy-preserving analysis, the answer depends on the purpose of the run. When Clio is used for research or to analyze product usage in aggregate, it gives Anthropic employees no access to raw user conversations or to customer-specific data. The administrator should give the full picture, though. Anthropic uses a different version of Clio to improve its safety systems, and results from those safety-focused runs can be linked back to individual accounts. Strict access controls restrict who can view those results to a small number of authorized staff.